"Salesforce (Beta)" is the entry under Organization settings > Connectors in Claude where the Salesforce MCP connector for the Salesforce in Claude plugin is configured. A Primary Owner or Owner selects it, enters the External Client App's consumer key in the OAuth client ID field, enters the consumer secret in the OAuth client secret field, and saves. Both values come from the organization's Salesforce admin.